The Code with Claude session on eval-driven agent development, which Anthropic lists for San Francisco, is described as a 45-minute hands-on exercise. According to the listing, attendees wire up a Managed Agent that generates slide decks. They then score that agent against SlidesBench and iterate the prompt based on what fails. An eval, short for evaluation, is a test that scores an AI system's output, and SlidesBench is what the session uses for that scoring.